Getting printable words out of an agent's message in a Claude Managed Agents stream takes a few hops in Java, since the message holds content blocks and a block's text is optional. The client walks the blocks, skips any with no text present, and prints the rest. In the Anthropic Java SDK, whose Managed Agents calls sit under `client.beta()`, the walk starts at `event.asAgentMessage().content()` and the skipping is done by `block.text().ifPresent(...)`.

```java
var blocks = event.asAgentMessage().content();
blocks.forEach(block -> block.text().ifPresent(textBlock -> System.out.print(textBlock.text())));
```